Usage and Cost Analytics API queries on Claude Platform read stored reports. They run no model, and their token consumption is zero. When an organization has the credential, these real numbers are preferred over any estimate of where tokens go. Three sets of rules deserve study before the first request: the limits on dates, the paging of rows, and the handling of empty results. Each one shapes how a query is written and how its response is interpreted.